When the Claude Messages API has no usable Thread state for the response named in `previous_message_id`, the conversation cannot be continued from that point. Sending the full conversation again with `thread: {"type": "create"}` begins a new Thread and gets past the problem. The condition shows up as a 404 response from `POST /v1/messages` whose `error.details.error_code` value is `thread_not_found`.